**Owner of a customer's EFS key: what Anthropic leaves unchecked**

The owner of an encryption key registered for a customer in Enterprise Frontier Safeguards (EFS) controls how that customer's data is encrypted. Anthropic doesn't check who that owner is. The company running the platform on Claude Platform has to do it, and it does so first, before adding the key. It looks at the AWS account, Google Cloud project or Azure tenant in the returned values and confirms that it belongs to the customer, using its own records or a contact it already trusts.